`not_found_error` is the type on both 404s from the Claude Compliance API's local session endpoints: `Local session not found.` and `Local sessions are not available.` Since status and type are identical, only the message text separates them. The first concerns one session ID that isn't readable; the second means the endpoints are unavailable to the parent organization.